The alts-brief skill in Anthropic's Claude for Financial Advisors plugin does not let a differently named figure stand in for a column's metric. An estimated position value does not fill the NAV (net asset value) column, and a purchase amount does not fill Commitment; those columns stay "not available". The figure goes on the fund's line under the table, with the platform's own name for it and the date the platform gives. A "NAV Date" shown beside an estimated position value dates only that value.